**I misspelled an organization's name in Claude for Government and also linked it to the wrong billing account. Where do I edit those?**

Both fixes go through Anthropic. In Claude for Government, a tenant administrator contacts Anthropic to rename an organization, and also to change which billing account an existing organization is linked to. The billing account is the credit and seat pool that funds the organization.

A third case works the same way: if you're filling in **Add organization** on the Organizations page and the account you need doesn't appear under **Billing account**, contact Anthropic. It's worth double-checking the name and account before you create an organization.